**Retry procedure after `finish_reason: "length"`**

`finish_reason: "length"` on a `response_format` request through the Claude API's OpenAI SDK compatibility layer warns that the JSON can be cut short or absent. The procedure is:

1. Discard the output.
2. Send the request again with a higher `max_tokens` or `max_completion_tokens`.
3. If the second attempt ends with the same value, stop resending.
4. Check that the prompt and the schema ask for the same keys and values.

On models later than Claude 5.5, the value can also indicate a response that doesn't match the schema.